**Look-alikes: three Claude Platform pairs that are easy to mix up**

**`"omitted"` versus `"disabled"`.** These values answer different questions. On Claude Fable 5 and Claude Mythos 5, launched June 9, 2026, `"omitted"` was the default for `thinking.display`, the field that decides whether readable thinking summaries appear in a response. Claude Opus 4.8, Claude Opus 4.7, and Claude Mythos Preview had that same default, and `display: "summarized"` turned the summaries on. By contrast, `thinking: {"type": "disabled"}` asks for no thinking at all, which Claude Fable 5 and Claude Mythos 5 did not support. A response from those two models with no summary does not mean thinking was off.

**An advisor cap versus a model's output limit.** The advisor tool lets a request consult a separate advisor model. On June 2, 2026 it gained a `max_tokens` parameter that belongs on the advisor tool definition, at `tools[].max_tokens`. It limited the advisor model's output for each call, lowering latency and output token cost when full-length advice was unnecessary. It is a different thing from a model specification such as the 128k max output tokens of Claude Fable 5.

**`GetEnvironment` versus `ListComplianceActivities`.** Both are IAM actions for Claude Platform on AWS, and their endpoints arrived there a day apart.

| IAM action | Endpoint it authorized | What the endpoint serves | Reached Claude Platform on AWS |
|---|---|---|---|
| `ListComplianceActivities` | `GET /v1/compliance/activities` | The Compliance API Activity Feed | June 9, 2026 |
| `GetEnvironment` | `GET /v1/environments/{id}/work` | Pending work for a self-hosted sandbox | June 10, 2026 |

The second row holds the trap: the endpoint lists work, yet the action that authorized it begins with `Get`.